**Provider review in Manual mode: flagged commands**

The provider's review is a check that the inference provider performs on Claude's shell commands when a Claude tab session runs in Manual mode. It applies to Claude Desktop 19.39161.1 or later on 3P with Microsoft Foundry. When the review flags a command, that command doesn't run. Claude also doesn't ask the user about it, so the flagged command is not put to the user for approval.